Shachar Hirshberg, co-founder and CEO of the cybersecurity startup Artemis, described the effect on customers in Anthropic's case study: "The investigation backlog for our customers didn't shrink. It disappeared." He said Artemis helps them move from triaging a fraction of alerts, hoping the skipped ones were benign, to having every single alert investigated with the same analytical rigor. Hirshberg added that Artemis uses its own platform internally to protect the company.